Switching Claude models changes how the same prompt is read, since responses to prompts differ from one generation to the next. Over several switches, a prompt ends up carrying lines aimed at models the application has left behind. Finding those lines cuts spend without costing quality. The practice is called auditing prompts against the current model, and it should be done today and repeated after every later model change.